No error appeared when the developer of a film-subtitle translator built his eval report, but the header reads "1 variant". He ran two versions of the app: the original, and one with a glossary added to the prompt, stored in a directory he called `glossary-test`.

The directory name is the cause. The full eval report viewer in the claude-api skill, `build-report.mjs`, recognizes variant directories only when they are named `baseline` or `v<N>`, where N is a number. Any other name is skipped silently, so the header count is the place to notice the loss.

He renames `glossary-test` to `v1` and runs the builder on `.claude/hillclimb/<flow>/` again. The header of the new `report.html` should now count both variants. Comparing that count with the number of versions actually run belongs in every check of the report before it is shared.